A chunk found by both semantic search and BM25 keyword search must appear only once in a hybrid candidate list. The Claude Cookbook's September 13, 2024 contextual retrieval guide handles this in Python by identifying chunks with the tuple `(doc_id, original_index)` and deduplicating the combined lists ahead of any scoring:

```python
chunk_ids = list(set(ranked_chunk_ids + ranked_bm25_chunk_ids))
```

Here `ranked_chunk_ids` comes from the top 150 semantic results and `ranked_bm25_chunk_ids` from the top 150 Elasticsearch results. That size is fixed by the variable `num_chunks_to_recall` inside `retrieve_advanced`.